Telemetry from Claude Desktop on 3P (third-party deployments) can reach the OpenTelemetry collector without an authentication header even though credential forwarding is on. This happens when users authenticate with a credential the app never sends, such as a Claude Console sign-in, a Google credentials file or an AWS profile. The remedy is to supply headers through the `otlpHeadersHelper` script. When a credential is forwarded, the collector has to accept it exactly as it was issued. Both limits belong to the `inference-credential` value of `otlpAuthMode`.